Working out the last possible filing date, counting how often a justice ruled a certain way, and estimating a plaintiff's chance of prevailing on summary judgment are three tasks that a Westlaw Deep Research run in Claude is not intended to perform. They represent calculations, analytics requests and outcome predictions. Looking up information about a specific judge, attorney or party is likewise listed under "When Not to Use" for the CoCounsel Legal plugin.